**I've logged the request bodies my agent sends to Claude Fable 5.2. How can I see what changed between turns that's killing the thinking blocks?**

Run `prefix_diff.py`, a Python 3 script from the Claude API's preserved-thinking migration workflow. Preserved thinking requires that the `system` prompt, the set of `tools` and the messages before a `thinking` block still match what produced that block. The script diffs consecutive request bodies in just the parts the check compares, and it names each difference in the API's own vocabulary. If you also want to find the code responsible, use its `--scan` option, which greps a repository for the usual causes of edits to that prefix.